**Q: I was contributing to the Model Context Protocol before the contributor ladder existed. I assumed adopting it reset everyone's permissions and we'd have to requalify. Is that so?**

It is not. SEP-2148, "MCP Contributor Ladder" (created 2026-01-15, status Final), establishes new processes without modifying existing structures. Current contributors retain their existing access and standing, so the proposal takes away nothing you already held. What it adds is a formal ladder of roles, responsibilities, and advancement criteria, from first-time contributor through Core Maintainer, which shows how to grow your involvement from where you are. Bear in mind that this is the design as accepted: a Final SEP is a historical record and does not reflect changes made after finalization.